**Follow the customer traffic to find the ID**

Ask which Claude Platform organization your customers' requests run through. That organization, and not your internal organization, supplies the ID for a customer's encryption key under Enterprise Frontier Safeguards (EFS). Open its organization settings page in the Claude Console (platform.claude.com/settings/organization) and take the UUID, leaving off the `org_` prefix. The result goes everywhere that the placeholder `<ORGANIZATION_UUID>` shows up in `customer-key-setup.md`, the instruction file that you give the customer for creating their key.